**The connector now shows a different account**

Beatriz, a consultant, signed in to her firm's document connector months ago by clicking through the browser. This morning she started Claude Desktop and the connector showed another account.

Her administrator turned on **Auto-connect with your identity provider** (`oauth.enterpriseManaged`) for that managed MCP server, which is set to **Bring your own client**. In Claude Desktop 20.24353.0 or later, a user who already signed in with a click is moved to the account that the identity provider names, and that can be a different account.

Claude Desktop tries the move after the user starts the app, signs in to the app, or opens the list of connectors, unless the server is in use. If the move doesn't work, the user stays connected with their own account, and Claude Desktop offers **Reconnect**.